Music creators looking for ways to discover sounds and develop ideas from royalty-free samples are the audience Splice names on its Claude marketplace page. Splice says there that its extensive sample catalog is put to work through discovery and ideation tools, and the component providing access to them is called the Splice MCP Server.